# Design note: an approved catalog of MCP servers for Claude Code

**Goal.** Developers using Claude Code should pick the MCP servers they want from a list that our team has approved, with all other servers blocked.

**Why we keep our own list.** Presence in the Anthropic Directory at https://claude.ai/directory shows that Anthropic reviewed a connector against its listing criteria. It isn't a security audit, since Anthropic doesn't security-audit or manage any MCP server. Approval is therefore our call.

**Enforcement.** We list the approved servers in `allowedMcpServers` and set `allowManagedMcpServersOnly: true`. Both parts are needed for the approved catalog pattern. With `allowedMcpServers` alone we would have a soft allowlist, and developers could widen it in their own settings.

**Discovery.** Claude Code ships no MCP server registry for users to browse and install from, so the catalog has to be published another way. Two options exist:

1. Post the approved list, along with the `claude mcp add` command for each server, somewhere developers will find it, such as the internal wiki.
2. Package the servers as plugins in a managed plugin marketplace, which developers browse and install from with `/plugin`.

**Alternative considered: plugin servers only.** Adding `mcp` to the `strictPluginOnlyCustomization` list stops users from adding servers through `.mcp.json` or `~/.claude.json`, while servers from plugins still load. It has a side effect: skills-directory plugins stop loading as plugins, and only the servers from other plugins keep loading.

**Decision.** We use the approved catalog pattern and publish the `claude mcp add` commands on the internal wiki.